**Replacements for the standard connector steps**

OAuth sign-in setup and the **Tunnel OAuth configuration** are the two procedures that take the place of the normal add-connector steps for a Claude Enterprise MCP tunnel. They come into play only when the MCP server's OAuth authorization server is inside your network or has a source-IP allowlist that blocks Anthropic. Setting up OAuth sign-in fits an authorization server with no route on the tunnel. Setting the **Tunnel OAuth configuration** fits one that has a route but no split metadata.